product-roadmap-deck is among the skills that Presentations & Slides Design - Automations.app, a Claude marketplace plugin, lists as included. Its described output is slides of three kinds: product strategy, roadmap and release-readiness. According to the listing, those slides come with dependencies, milestones, tradeoffs and honest commitments.